**Swapped the model name in our review bot to Claude Opus 4.8, touched nothing else, and it now catches a smaller share of our seeded bugs. Roll back?**

Read your prompt first. When a code-review harness (the prompts and pipeline around the model) was tuned for an earlier model, lower recall on Claude Opus 4.8 is likely a harness effect rather than a capability regression. Recall here is the share of real bugs that get reported. Look for phrases such as "be conservative," "don't nitpick," or "only report high-severity issues." Claude Opus 4.8 might obey them more faithfully than earlier models did: it can identify a bug, judge it to be below the bar you stated, and leave it out of the report.